**Q: What does the Claude plugin directory check in `.mcp.json`? My remote server is on plain `http://` for now.**

That URL blocks validation with **MCP server URL is not https**. Every remote MCP server needs a `type` of `http`, `sse`, or `ws`, plus a `url` in one of three forms: an absolute `https://` or `wss://` URL, a `${user_config.KEY}` reference to a value the plugin asks the user for, or `""` when the plugin has no fixed endpoint.

```json
{
  "mcpServers": {
    "my-server": {
      "type": "http",
      "url": "https://example.com/mcp"
    }
  }
}
```

The file as a whole is checked too. Invalid JSON blocks with **.mcp.json can’t be parsed**, and a server entry that doesn't match the MCP schema also blocks.